A call-quality scoring vendor treats each new client bucket as an isolated change. Its change ticket for a telecom client says "impact: this client only", and the developer is ready to approve it.

That impact line is too narrow for Enterprise Frontier Safeguards (EFS) on Claude Platform. Attaching a bucket that a customer holds can affect whether Transcripts and Safety Cases arrive in the organization's buckets, and the vendor's own bucket is among those that can be affected.

During the beta, the step to take is a conversation with the Anthropic account team. It comes before attaching the telecom client's bucket, and the same applies before registering an encryption key that the client holds. The developer should put the ticket on hold, list all of the organization's buckets under impact, and connect the bucket in the Claude Console or through the Admin API only after that conversation.